**`OTEL_LOG_TOOL_DETAILS` and names on Claude Code metrics**

`OTEL_LOG_TOOL_DETAILS=1` is a Claude Code OpenTelemetry (OTel) setting whose effect widened in version 2.1.273 (September 15, 2026). In addition to what it already did, it began to put real names on cost and token metrics.

```
OTEL_LOG_TOOL_DETAILS=1
```

Four kinds of names were included: those of agents, skills, plugins and MCP (Model Context Protocol) servers.